**Q: Does the Java SDK know about tools being added or removed partway through a conversation? I'm also hunting for the versions with the fallback changes and that `updates` thinking mode.**

Three releases of the Anthropic Java SDK cover those topics.

Version 2.52.0 (2026-07-24) added tool addition/removal blocks and `tool_change` events. It also expanded the client-side fallback credit token types and added a server-side fallbacks default option.

Version 2.53.0 (2026-08-07) added the `mid-conversation-tool-changes-2026-07-01` beta.

Version 2.58.0 (2026-08-26) added `updates` as a thinking display mode, in beta.

The tool change blocks and events shipped one release before the beta value, so 2.53.0 was the first version with both. For everything you listed, use 2.58.0 or later.